**Key-level access, two roles**

Anthropic's access for Claude customer-managed encryption keys (CMEK) is granted on a single Google Cloud KMS key. When the Google Cloud console's Grant access dialog lists the key ring or the project under **Resource**, the wrong target is selected. A complete grant has two roles, so the command-line route runs `gcloud kms keys add-iam-policy-binding` twice, changing only the last flag:

```bash
--role=roles/cloudkms.cryptoKeyEncrypterDecrypter
```

```bash
--role=roles/cloudkms.viewer
```

The console names these roles Cloud KMS CryptoKey Encrypter/Decrypter and Cloud KMS Viewer.